**Why the reported window differs from the requested one**

Ask for hourly Claude usage from `2026-09-01T10:43:00Z` to `2026-09-01T15:43:00Z`, and the response covers 10:00 to 15:00 UTC. It gains 43 minutes at the start and drops 43 minutes at the end. The Usage and Cost Analytics API (beta) moves each end of the range down to a UTC bucket boundary, here set by `time_bucket_width=1h`. Without that parameter, `starting_at` and `ending_at` round down to the hour.